An error page, with the code left unexchanged, is the right outcome when a callback returns and the browser's session now shows a different account or no login at all. Detecting that requires preparation. Include the account's ID in the form that starts the flow, proceed only when it equals the session's logged-in account, and save the session's account ID on the server next to `state`, `nonce`, and the code verifier. Comparing again before the code exchange completes the two account checks for adding Sign in with Claude (beta) to a logged-in account.